**When streaming, do I need buffers for both the command Claude sends to the sandbox and the output that comes back?**

Only the command needs a buffer. With `"stream": true` on a Claude API request that uses the code execution tool, the input to a sub-tool such as `bash_code_execution` streams incrementally as `input_json_delta` events, each carrying a `partial_json` string that you accumulate:

```sse
event: content_block_delta
data: {"type": "content_block_delta", "index": 1, "delta": {"type": "input_json_delta", "partial_json": "{\"command\": \"python analyze.py\"}"}}
```

Results are delivered differently. Each result block arrives whole in a single `content_block_start` event, so you can read it as soon as that event shows up. For a Bash result, `stdout`, `stderr` and `return_code` are already complete at that point.